# How to import an existing spend limit with the Anthropic Terraform provider

These steps bring a spend limit under the `anthropic_beta_spend_limit` resource of the Anthropic Terraform provider, which is in public beta. A spend limit caps metered spend for one scope and period.

**1. Declare the resource.** This example is a monthly per-user limit, the `user` scope that Claude Enterprise organizations set. In USD, "50000" is $500.00.

```terraform
resource "anthropic_beta_spend_limit" "example_beta_spend_limit" {
  amount = "50000"
  scope  = { user = { user_id = "user_01WxYzAbCdEfGhJkMnPqRsTu" } }
  period = "monthly"
}
```

**2. Find the spend limit ID.** Each limit has a unique tagged ID of the form `spl_...`.

**3. Run the import.** The resource supports the `terraform import` command, which takes the resource address and the spend limit ID:

```shell
terraform import anthropic_beta_spend_limit.example_beta_spend_limit '<spend_limit_id>'
```

**4. Check for an automatic raise.** The read-only `auto_raise` attribute is `null` unless the limit has a raise, which only a Claude Enterprise member's per-user limit can have, after an increase request is approved automatically. Anthropic reverts a raised limit some time after the raise's `expires_at`. To see what will happen then, read `auto_raise.reverts_to`. Its read-only `amount` variant stands for putting back the per-user amount the member had earlier, and its read-only `inherited` variant stands for removing the limit so an inherited one takes effect again.

**5. Compare amounts before applying.** Setting the limit to a different amount before the revert ends the raise for good: `auto_raise` becomes `null` and the limit is not reverted. Setting the same amount leaves the raise in place, and the limit still reverts.